Baseline latency and time to first token (TTFT) are two common measurements of speed for Claude models. The first covers the time to process the prompt and generate the response, without considering input and output tokens per second, and gives a general idea of how fast the model is. The second runs from the moment the prompt is sent until the model generates the first token of the response. TTFT is particularly relevant when using streaming, which returns output before it is complete, to give users a responsive experience.